**Which fields describe a repository?**

Marcus, a data analyst, is designing a table that rolls up Claude Code spending by project and by owning group. He needs to know which columns he can fill without maintaining a lookup sheet by hand.

With `OTEL_METRICS_INCLUDE_REPOSITORY=true` set on Claude Code v2.1.269 or later, the OpenTelemetry export supplies four attributes, derived once per session from the repository's `origin` remote:

- `vcs.repository.url.full` is the browser URL without `.git`, such as `https://github.com/example-org/example-repo`.
- `vcs.owner.name` is the owner or group path, such as `example-org`. It is omitted when the remote path has a single segment.
- `vcs.repository.name` is the bare name, such as `example-repo`.
- `vcs.provider.name` is `github`, `gitlab`, `bitbucket`, or `gitea` when Claude Code recognizes the remote's host or URL shape, and is omitted otherwise.

Marcus should let the owner and provider columns be empty.